Two commands take a remote Model Context Protocol (MCP) server from zero to a live URL on Cloudflare Workers, according to the skill that points to `references/deploy-cloudflare-workers.md` as the fastest deploy. A developer who wants portability instead can follow `references/remote-http-scaffold.md`, a Node/Python scaffold using Express or FastMCP that runs on any host. Both reference files are cited by `build-mcp-server`, a skill in the mcp-server-dev plugin of Anthropic's claude-plugins-official repository.